**Where is the delete button for an EFS storage destination, and why might the row linger?**

*New admin here. I need to remove a Draining S3 bucket from Enterprise Frontier Safeguards on Claude Platform.*

For Enterprise Frontier Safeguards (EFS, in beta), open the Data retention page in the Claude Console. Under **Storage destinations**, choose **Delete** in the row's menu; a refusal message explains why. If the row remains after a few minutes, choose **Finish deleting**. If it remains after an hour, contact your Anthropic account team.

The Admin API calls the destination External Storage, and deleting one for a `draining` bucket takes more than one call. In the Python SDK:

```python
client = anthropic.Anthropic()

deleted = client.beta.organization.external_storage.delete(
    "estrg_01SDCCSbTxrXDpWc1phhtcfK"
)
```

The first call returns a 400 error with `external_storage_in_use`. If the External Storage's `status.removal_started` is `true`, resend every few minutes until it succeeds.